During code review at a car rental company, someone notices that the reconciliation script uses tonight's date for everything: naming a missing-event record, starting its countdown, and choosing where to fetch from.

The script implements the Claude Compliance API's daily Security posture check, and the case is row 10 of its decision table: the Security posture endpoint shows an attestation with no matching stored Activity Feed activity. The right value here is the response's `attested_at`:

- Key: the placeholder, the stand-in for the missing activity, is keyed on the control and `attested_at`.
- Countdown: the 15-day wait before storing and flagging the placeholder counts from `attested_at`. A first run stores it at once, with no review.
- Re-read: with nothing stored for the control, read the feed again from `attested_at` inclusive.

When you do have stored activities for the control, the re-read starts from the newest of them instead.